**Q: We're moving a Claude app to Claude Models on Google Cloud (Google managed). Should `fast-mode-2026-02-01` come along in our shared client config?**

A: Leave it out. Fast mode on the Google managed platform runs without that beta, and sending it breaks fallback. A standard-speed request that carries `fast-mode-2026-02-01` returns a 400 error there.

This affects two setups. With client-side fallback, where the SDK middleware resends a refused request to another model, the retry would include the beta again, so a standard-speed retry fails. With a retry that you write yourself, deleting `speed` while the beta remains produces the same 400. Remove the beta from the original request's configuration so that neither retry carries it.